A product manager at an online marketplace is deciding whether to offer machine-written ad text, and her team worries that sellers will dislike it. She looks for a company that measured how sellers reacted. Anthropic's case study of Cox Automotive gives a number: the company received 80% positive feedback from sellers using vehicle listing descriptions generated with Claude. At Cox Automotive, listing descriptions are produced in Autotrader Private Seller Exchange (PSX), which powers consumer peer-to-peer vehicle sales. The system combines what the seller enters with verified vehicle data and keeps human review and editing in the process, so the 80% figure describes a setup in which people can check and change the text. Cox Automotive accesses Claude through Amazon Bedrock.